**Q: Which of my workspaces get screened for misuse automatically? We have a mix: default storage, one on Enterprise Frontier Safeguards, one on Legacy ZDR.**

On Claude Platform, Anthropic's automated safety monitoring systems check prompts and responses for misuse as follows:

| Workspace | Automated check |
| --- | --- |
| Anthropic-managed storage | Yes |
| Enterprise Frontier Safeguards (your own storage and review) | Yes |
| Legacy Zero Data Retention (ZDR) | No |

So your Legacy ZDR workspace is the one left out. Where the check runs, it's fully automated, and no person sees your content at that step. It also leaves no `anthropic_access` event, the record that Access Transparency creates when someone at Anthropic views your data.